An escape-room studio built a hint agent on Claude Managed Agents (beta) and shows players the session transcript. The developer noticed that messages from some advisor models (models an agent consults mid-turn) appear to clients only as `[{"type": "redacted"}]`. He tried to borrow the trick to hide puzzle solutions, putting a `redacted` block in his own `user.message` event. The request came back with a 400 error.

Clients cannot send `redacted` blocks. Any event a client sends that contains one is rejected with a 400. The block travels in the other direction: the platform delivers it as message content when an advisor model returns redacted results, while the agent reads the full advice server-side. To keep solutions away from players, the studio's own app has to choose which events it displays.